A legal operations manager wants to know where the review tool learns her team's categories and cutoffs, and where the details of one particular acquisition should go. The diligence-issue-extraction skill in Anthropic's corporate-legal plugin (claude-for-legal repository) reads two files:

```
~/.claude/plugins/config/claude-for-legal/corporate-legal/CLAUDE.md
~/.claude/plugins/config/claude-for-legal/corporate-legal/deals/[code]/deal-context.md
```

The first file holds the practice-wide settings: the diligence structure, meaning categories and materiality thresholds, and the issues memo format that governs how findings are stated. The second, kept per deal code, holds thresholds specific to that deal and the location of the virtual data room (VDR). When `deal-context.md` does not exist, the skill instructs Claude to ask which deal the work is for. The manager therefore keeps house standards in `CLAUDE.md` and puts deal-level details in each deal's own file.